Grace, a data engineer at a bank, closes and picks up several tasks on her team's board each day. By morning she has lost track of which cards she moved and what is queued next.

The `/standup` skill in Anthropic's Engineering plugin, part of the knowledge-work-plugins repository, can read this for her on one condition: a project tracker must be connected. The skill writes that connector as the placeholder `~~project tracker`. When it is available, Claude is instructed to pull tickets moved to "in progress" or "done" and to show upcoming sprint items, meaning work still ahead in the team's sprint. Grace runs `/standup`, and her update is laid out under Yesterday, Today and Blockers, a template that includes ticket references for completed and planned items. If no tracker is connected, she can tell Claude what she did.